**Can 30-day retention be switched on for only the Claude Opus 5.6 calls, while everything else in the same workspace stays on Legacy ZDR?**

No, because the setting applies to a whole workspace. Legacy ZDR means any zero data retention arrangement other than Enterprise Frontier Safeguards ZDR. When yours doesn't cover Claude Opus 5.6, you can enable 30-day retention for a workspace and call the model from that workspace. Everything else in that workspace falls under the setting too, so separate your traffic. Any workload that needs Legacy ZDR belongs in another workspace, and it has to run on a model that doesn't require retention.